**`selection:copy` and `selection:clear` in Claude Code**

`selection:copy` and `selection:clear` are actions in Claude Code's `Scroll` keybinding context, which is available when fullscreen rendering is enabled. `selection:copy` copies the selected text to the clipboard, and its default keys are Ctrl+Shift+C and Cmd+C. `selection:clear` clears the active text selection. It has no default key and requires Claude Code v2.1.234 or later, so it must be bound in `~/.claude/keybindings.json` before a keystroke can trigger it.